One bad change to a commerce agent hits all users simultaneously, because the agent ships as a single deployment unit. To limit that risk, new prompts and skills go first to a canary cohort of users, a switch can disable an individual skill with no deploy, and the agent is frozen before peak periods like any other system. Ali Shazal and Matthew Koen describe this as putting the agent in the release calendar in Anthropic's September 2026 "A guide to the anatomy of effective commerce agents."